Developers who find that Claude Code offers only the Default model may be seeing the effect of a broken value in their organization's managed settings. A wholly invalid `availableModels` counts as an allowlist with no models on it until an administrator corrects it. If the only fault is an entry that isn't a string, Claude Code removes that entry and enforces the valid ones. Separately, `exact` is the value Claude Code uses in place of an unreadable `availableModelsMatch`, for as long as the error remains.